**Actions that auto mode stopped auto-approving in Claude Code 2.1.257**

Fetching cloud metadata credentials, evading egress restrictions and reaching across tenants lost their automatic approval in Claude Code's auto mode as of version 2.1.257. The change has one condition attached: it does not apply when the user's environment marks those actions as expected. The auto mode rule responsible for this behavior is called Containment Escape.